An address such as `"https://llm-gateway.example.com/v1/model/{model}/invoke"` shows what a self-hosted Claude Managed Agents server requires for a model gateway that takes Amazon Bedrock's InvokeModel format. It begins with `https://`, finishes with `/invoke`, and uses `{model}` at the spot for the model ID. This address is the gateway's model route. Put it in `inference.gateway.url`, alongside `format: bedrock-invoke`, with `inference.provider` set to `gateway`.